**I'm drafting the spec for the HTTP service behind our Claude support agent. What goes in, what comes out, and what else belongs in the spec?**

For the basic contract, the service could accept the user input and return the Assistant response, meaning Claude's reply, in its entirety. Beyond that, it could have three characteristics:

- **Server-Sent Events (SSE):** real-time streaming of responses from server to client, for a smooth, interactive experience.
- **Caching:** it can improve response times and reduce unnecessary API calls.
- **Context retention:** context is maintained when a user navigates away and returns, which is important for continuity.

These are possibilities for the design, so your spec can state which ones you'll implement. Flask and FastAPI are example frameworks for building the service.